Over a long weekend, a pottery studio's glaze-recipe indexer did almost nothing, because it was waiting for more budget. By Tuesday it had ended with `timeout_error`, and the developer wonders how an inactive job can time out.

The indexer is a workflow run, one execution of a program that an agent writes to run many agents, using dynamic workflows in Claude Managed Agents (beta, header `managed-agents-2026-04-01`). Every run has a lifetime: 24 hours by default, or a lifetime that the agent sets. Reaching it ends the run with `timeout_error`.

The clock doesn't stop during a pause, whether the pause came from the session's budget or followed an interrupt. No event tells the client which lifetime the agent chose, so the deadline can't be read from the stream. A budget pause is best resolved promptly, by raising or removing the budget.